**Which workspaces can't use Enterprise Frontier Safeguards?**

*I assumed any workspace could have EFS once our organization got access. Are there exceptions, and what does an "Ineligible" badge on the card mean?*

That assumption doesn't hold. On Claude Platform, Enterprise Frontier Safeguards (EFS, in beta) is unavailable for the Default Workspace, so you need a different workspace for EFS traffic. A workspace that handles protected health information (PHI) must also stay off EFS. Keeping PHI in a separate workspace isn't sufficient either: those workloads belong in an organization that doesn't get EFS.

When the Claude Console labels the **Enterprise Frontier Safeguards** card **Ineligible**, read the tooltip on that badge. It gives the reason the card is marked that way and tells you what to do about it.